**Q: Each hit from my vector store has `url`, `heading` and `body`. How do those map onto a search result for Claude in Go, and is there anything else to fill in?**

They map onto three fields of `anthropic.SearchResultBlockParam`, the Anthropic Go SDK struct for a Claude API `search_result` block, and a fourth field configures citations.

- `Source` is a string, such as the URL `"https://docs.example.com/auth"`, so your `url` goes here.
- `Title` is a string, such as `"Authentication"`, which suits your `heading`.
- `Content` is the retrieved text, given as a slice of text blocks built from your `body`.
- `Citations` is the citation config.

```go
&anthropic.SearchResultBlockParam{
    Source:    url,
    Title:     heading,
    Content:   []anthropic.TextBlockParam{{Text: body}},
    Citations: anthropic.CitationsConfigParam{Enabled: anthropic.Bool(true)},
}
```

Assign that pointer to `OfSearchResult` on an `anthropic.ContentBlockParamUnion` to use it in a message.